**Getting Claude Code users to install your tool's plugin**

A maintainer who wants Claude Code to suggest a plugin when Claude runs their CLI or SDK first needs that plugin listed under one of Anthropic's official marketplace names, such as `claude-plugins-official`. A listing in `claude-community`, the community marketplace, doesn't qualify. With the listing in place, the tool checks whether it is running inside Claude Code and, if so, prints a single line to stderr. That line is the `<claude-code-hint />` tag.